# How to Load Your Own Plugin in Claude Code Without a Marketplace

Claude Code offers two routes for a plugin that isn't installed from a marketplace catalog. They give the plugin different origins, the part of its id after `@`.

## Route 1: one session only

Use any of these:

* Start Claude Code with `--plugin-dir` or `--plugin-url`.
* Set `CLAUDE_CODE_PLUGIN_DIRS`.
* Pass the `plugins` option from an Agent SDK app.

The id ends in `@inline`, and the plugin loads for that session alone. It is on by default. Either `defaultEnabled: false` in the manifest or `"<name>@inline": false` in a settings file keeps it off.

## Route 2: a skills directory

Save the plugin directory under `~/.claude/skills/` or the project's `.claude/skills/`. It must contain `.claude-plugin/plugin.json`. The id ends in `@skills-dir`, and the manifest's `defaultEnabled` decides its state unless a settings file says otherwise. A plugin in the project's directory also loads only after a trust check.

## Write the right id

For both routes, the name in the id is the manifest's `name`. A marketplace plugin would use its `marketplace.json` entry name instead. Take this manifest:

```json
{
  "name": "changelog-tools",
  "defaultEnabled": false
}
```

Saved under `~/.claude/skills/`, the plugin stays off until settings contain:

```json
{
  "enabledPlugins": {
    "changelog-tools@skills-dir": true
  }
}
```

## Apply the change

An open session keeps the plugins it loaded at startup or at its last reload. Editing a settings file enables the plugin outside the `/plugin` panel, so follow it with `/reload-plugins` or a new session.